An `AskUserQuestion` or `ExitPlanMode` call in Claude Code, whether or not it was declined, is traced through the OpenTelemetry `tool_decision` event. So is a call approved at a prompt whose check no `category` value names, and one that a `canUseTool` callback or `--permission-prompt-tool` tool approved when only a `PreToolUse` hook required the prompt. On v2.1.307 through v2.1.311, the only versions that send `claude_code.safety_event`, such calls have no safety event, apart from the `"hook_review"`, `"sandbox_network"`, or `"sandbox_other"` events that may follow once they have run.